Releasing a redesigned booking form worries a tech lead at a hotel-reservation startup. She wants a new switch whose name does not clash with an existing one, a way to enable it in one environment at a time, a gradual release watched by metrics, and a review step before changes go live. The flag management skills of the GrowthBook Skills plugin, listed in the Claude plugin marketplace, cover each need. According to the listing, they create feature flags with collision-safe key validation, which checks a new key against clashes. They toggle environments on or off. They configure targeting rules, which decide who receives a flag, and progressive rollouts with metric guardrails. They also manage draft revisions and approvals. She begins with `/growthbook:gb-setup` for API credentials, then creates the flag with:

```
/growthbook:flag-create
```